Ivo hand-edited the time limit on a shared research server and left a typo. Claude Desktop users now see `Couldn't start Claude Code on <host>` in their SSH remote sessions, asking IT to fix the settings file.

He selects **View details**. When only the contents of `/etc/claude-desktop-ssh/settings.json` are wrong, he writes the file again with his own number in place of 60, and stops:

```json
{"unattendedLimitMinutes": 60}
```

A second server shows the same card, but its details name a file system. Changing an owner or mode doesn't help there. If the details say that `/` or `/etc` is on that file system or shows uid 65534, or they name a 9p share, replacing the folder doesn't help either. Ivo then follows the details or removes the file, and stops. In no case does he run `chown` or `chmod` on the existing file.